Three to five sentences is the most that a sales outreach email should contain in total, and it should have no paragraphs. An opening about the prospect's activity, a link to what the sender can offer and one request all share that space. The limit is the "Total length" rule for email in the outreach formats guide that accompanies the compose-outreach skill of the Common Room plugin, found among the partner-built plugins in the anthropics/knowledge-work-plugins GitHub repository.